Priya runs IT for a small logistics firm. A colleague has moved from the engineering team to finance, and Priya wants to change what that person is allowed to be in the company's Anthropic organization from her onboarding script, without removing and re-adding anyone.

The Update User endpoint, part of the Claude API's beta organization reference for users, does this job: it updates a member's organization role. It is an HTTP POST request to `/v1/organizations/users/{user_id}` on `https://api.anthropic.com`, so the full address is:

```
POST https://api.anthropic.com/v1/organizations/users/{user_id}
```

Priya's script puts the colleague's User ID in place of `{user_id}` and sends the new role as the `role` field of a JSON body. Which roles are accepted depends on the organization type, and for Console and API organizations `admin` cannot be assigned this way.